# Briefing: Zoom Meeting SDK for Android, as Mapped by the Zoom Plugin

**Subject.** The Zoom plugin is a partner-built Claude plugin, published in Anthropic's knowledge-work-plugins repository on GitHub, for planning, building and debugging Zoom integrations. Its Android Reference Map covers the Zoom Meeting SDK on Android.

**Where it points.** For the API reference, the map gives https://marketplacefront.zoom.us/sdk/meeting/android/index.html. For the docs, it gives https://developers.zoom.us/docs/meeting-sdk/android/.

**What it considers notable.** The map singles out five areas of the Android API surface:

1. Meeting lifecycle and service controllers.
2. Audio/video/share controllers.
3. Breakout room and webinar interfaces.
4. AI Companion / smart summary interfaces.
5. Raw data helpers and delegates.

The first two areas are groups of controllers, the next two are groups of interfaces, and the last covers helpers and delegates for raw data.

**What it says to watch.** Under the heading "Drift Signals to Watch", the map records two signs that the SDK's interfaces are changing. One concerns additions: `AI Companion`, `smart summary` and `avatar` interfaces are newly added. The other concerns older names: legacy helper names have been retained, and new parallel interfaces exist alongside them.

**How the two lists overlap.** AI Companion and smart summary appear in both places, once as a notable API area and once as newly added interfaces to watch. The `avatar` interfaces appear only among the drift signals and are not one of the five notable areas.